**Can we make new workspaces default to EFS settings, and is that step mandatory?**

*We're rolling out Enterprise Frontier Safeguards on Claude Platform, and several teams create their own workspaces. Is there an org-level control, and do I need it to finish setup?*

There is one, and you can skip it. Enterprise Frontier Safeguards (EFS), which is in beta, offers a policy for new workspaces in the Claude Console. The policy covers your whole organization, and in it you select the settings that new workspaces get, so that they use EFS controls. It is the fourth of the five setup parts and the only one marked optional. The other four are getting access, adding cloud resources, turning on EFS for a workspace, and checking your setup.